An engineering manager has two reports of the same kind of parsing mistake, in two places in her company's file-sync service, and time to examine only one this week. The reasoning behind the Early Reachability Audit, a stage of the attack-surface-analysis skill in the Claude Security plugin for Claude Code, tells her what to look at. It holds that "a bug's consequence is set less by the bug than by where it sits."

The same defect is critical in a handler that an unauthenticated attacker drives with one unsolicited message, and minor in code reachable only by an authenticated peer deep in an established session. So she should ask where each mistake sits. The audit maps that position for sensitive or complex code: reachable before authentication, without victim interaction, or before the protocol transition that should gate it.